**Keeping memory available on Anthropic-operated cloud platforms**

Suppose a Claude Managed Agents (beta) agent runs through Claude Models on Google Cloud (Anthropic managed) or Claude Platform on AWS, and you plan to move its tools to a worker on your own hosts. Sessions in that self-hosted sandbox lose something that otherwise survives such a switch, because both platforms limit it to cloud environment sessions. The feature left behind is memory stores.